**Letting an MCP client fetch information from a server**

An application that offers file browsing, or that lets users mention documents in a chat, needs a way to pull information out of its Model Context Protocol (MCP) server. In an ordinary HTTP server, that job would fall to a handler for GET requests. MCP has a comparable building block for making data available to clients, and it is called a resource. When the need is to retrieve information held by the server, a resource is the feature to define.